**Our tenant enforces *Require compliant device*. Will sign-in to the local Microsoft 365 connector in Claude Desktop on 3P satisfy that policy?**

That depends on which sign-in route the device takes. On Windows and macOS, sign-in goes through the OS identity broker, the operating system's sign-in component, when the device is set up for it. The user sees a system account picker, and the resulting tokens carry the device identity claim. Device-based Conditional Access policies such as *Require compliant device* evaluate that claim.

When the broker is unavailable, sign-in opens the system browser under the default `microsoftAuthBroker` setting of `auto`. Device-based policies block a browser sign-in unless the browser itself provides the device identity, so set your devices up for the broker or use a browser that supplies that identity.